Building the tool list for a Claude API request in Go means producing union values, one per tool. If your own tool is a `ToolParam` variable called `t`, take its address and wrap it before handing it to the `Tools:` field. The wrapped form in the Anthropic Go SDK is `anthropic.ToolUnionParam{OfTool: &t}`.

```go
resp, err := client.Messages.New(context.Background(), anthropic.MessageNewParams{
    Model:     "claude-opus-5-6",
    MaxTokens: 16000,
    Messages:  messages,
    Tools:     []anthropic.ToolUnionParam{{OfTool: &t}},
})
```